**Mid-conversation system message compared with its two alternatives**

The mid-conversation system message, a `role: "system"` entry appended to `messages` in the Claude Messages API, has an advantage over each of the other ways to add an instruction late. Against a `user` message, it offers operator-level priority, which suits facts and constraints that must hold even when the end user wants something else. Against an edit to the top-level `system` field, it offers the same priority without the prompt cache miss that such an edit causes. Supported models include `claude-opus-5-6` and `claude-opus-4-8`; on an unsupported model, migrate or use the top-level `system` field.